# Decision guide: choosing channels with the campaign-plan skill

The campaign-plan skill in Anthropic's Marketing plugin tells Claude to recommend channels based on audience and goal. Four questions follow that logic.

**Which objective is the campaign serving?** The skill names five types, each with its measures:

| Objective | Measured by |
|---|---|
| Awareness | Reach, impressions, share of voice |
| Consideration | Content engagement, email signups, webinar attendance |
| Conversion | Signups, demos, purchases, pipeline |
| Retention | Churn reduction, upsell, NPS (Net Promoter Score) |
| Advocacy | Referrals, reviews, UGC (user-generated content) |

**Where is the audience, and how close is it to buying?** The brief's Target Audience section describes the primary segment, and a secondary one if applicable, with pain points and motivations. It says where those people spend time and whether their buying stage is awareness, consideration, or decision.

**Which kind of channel is under consideration?** Three groups are available. Blog, email, website, and social media profiles are owned. PR, influencer partnerships, guest posts, and community engagement are earned. Search ads, social ads, display, sponsored content, and events are paid.

**Does the message need to change by channel?** The Key Messages section holds a one-sentence core message and 3-4 supporting messages aimed at audience pain points, each backed by proof points. If different tones are needed, it adds variations by channel.

Once a channel is recommended, its entry in the brief explains why it fits the audience and objective, recommends content formats, and rates effort as low, medium, or high. A budget allocation suggestion is added if the user provided a budget.